When an application returns a conversation summary to the Claude API beta Messages endpoint (`POST /v1/messages`), two values in the summary block must travel back exactly as they arrived. One is a signature computed over the summary, and the other is opaque metadata left by prior compaction. On the `compaction` block these are named `signature` and `encrypted_content`, respectively.

```json
{
  "type": "compaction",
  "content": "<summary text as returned>",
  "encrypted_content": "<value as returned>",
  "signature": "<value as returned>"
}
```